**The Domain Allow List of a Zoom App**

The Domain Allow List is a setting on a Zoom App's Feature tab in Zoom Marketplace. For local development through an ngrok tunnel, the Zoom plugin's Zoom Apps SDK Debugging Guide puts the ngrok host in it, written without a protocol: `xxxxx.ngrok.io`. A second entry, `appssdk.zoom.us`, is added if the app uses the CDN.